Dog-walking visit reports get turned into records by Claude, and the first request fails with a 400 error. The top level of the schema is closed properly, but the developer set `additionalProperties` to `true` on the nested `walk` object.

Structured outputs, the Claude API feature that holds replies to a JSON schema, need `"additionalProperties": false` on each object, nested ones included. Any other value for that keyword returns a 400 error. The `required` keyword is supported, so mandatory fields can be listed as usual:

```json
{
  "type": "object",
  "properties": {
    "dog": { "type": "string" },
    "walk": {
      "type": "object",
      "properties": { "minutes": { "type": "integer" } },
      "required": ["minutes"],
      "additionalProperties": false
    }
  },
  "required": ["dog", "walk"],
  "additionalProperties": false
}
```

Strict tools (`strict: true`) share this limitation with JSON outputs. Claude 5.5 and earlier models differ in some rules and limits.